Priya runs infrastructure for a small logistics company and keeps its Anthropic organization in Terraform. She wants her configuration to say where a workspace's retained inference data goes, and she finds two resource types that both seem to describe a workspace.

In the Anthropic Terraform provider, which is in public beta, `anthropic_beta_workspace` manages the same workspace as `anthropic_workspace`. The difference is that it carries the arguments that are still in beta. It adds `inference_data_privacy`, the argument that attaches External Storage and sets where retained inference data and transcript copies go. Since Priya needs that argument, she uses `anthropic_beta_workspace`.

Both types point at the same underlying workspace, and a workspace should be managed with one of the two types, not both. Priya therefore keeps a single resource block for each workspace, of one type only.